After Anthropic approves an AWS account for Amazon Bedrock zero data retention (ZDR) for end customers, the program's card on the console's **Trusted access programs** page displays an **Opt in** button. Provided no ineligible traffic remains in the account, click it and confirm with a second **Opt in** click. A missing button sends you to the AWS CLI. Run `aws bedrock get-trusted-access-program --program-identifier anthropic-zdr-platform --region us-east-1` and verify that it reports `eligible`. Follow with `aws bedrock put-trusted-access-program-account-enrollment --program-identifier anthropic-zdr-platform --opt-in enabled --region us-east-1`. Opt-in is complete once the status reads `enabled`.